`voyage-multimodal-3.5` is a Voyage AI multimodal embedding model that vectorizes interleaved text, images, and videos. It is described as the first production-grade video embedding model. The context length is 32,000 tokens, and the embedding dimension is 1024 by default, with 256, 512, and 2048 also supported. Call it with `multimodal_embed()` rather than `embed()`, the method used for Voyage AI's text embedding models.